Claude Opus 5.5 (`claude-opus-5-5`) is the advisor to use when a developer can't meet the data retention requirement of Claude Opus 5.6. In the beta advisor tool, the advisor is the model that an executor model consults mid-generation. Claude Opus 5.5 isn't a Covered Model, the class that requires 30-day retention unless the organization qualifies for zero data retention. It can advise the same executors as Claude Opus 5.6.